The Radix Underwriting plugin for Claude includes a connector that carries the same name as the plugin, Radix Underwriting. This connector connects to `underwriting-mcp.radix.com`. It is the bundled link to the Radix Underwriting MCP (Model Context Protocol) server, and the Claude marketplace lists it under "What's included" alongside the plugin's four skills.